**A "wrinkle" in a synthetic test question**

A wrinkle, in the example planning output of the Claude Cookbook's synthetic test data recipe (August 2024), is a complicating detail in a customer's question, such as an item bought on sale or a return outside the window. The plan, shown in a Python notebook set to `claude-sonnet-5-5`, said that a good test question for a support bot answering from policy documents has such a detail and also needs information from more than one policy section. The combination checks whether the bot reads the policies carefully instead of just matching keywords.